Comparing ways to cut Claude API spend takes four pieces of information per option: what it is, whether it is free of quality loss or trades cost for intelligence, the most it could save, and where that estimate came from. The estimate's origin is a measurement, usage logs, or a code estimate, and the saving is expressed only in the unit tier that data can back. The `/claude-api cost-optimize` report gathers these in its ranked shortlist, whose header is `Lever | Type (free win / tradeoff) | Savings ceiling | Data source (measured / usage logs / code estimate)`.